**In the value-creation-plan skill's 100-day plan, the top initiatives launch in the second phase, correct?**

Correct. The `value-creation-plan` skill in Anthropic's anthropics/financial-services repository places that launch in Days 31-60 after closing, the phase named "Plan & Initiate", and it specifies the top 3-5 value creation initiatives. In the same window the strategic plan is finalized and communicated to the organization, add-on M&A pipeline development begins, and hiring for critical gaps takes place. Days 31-60 are also when the new reporting cadence is implemented, consisting of a weekly flash, a monthly review and a quarterly board.